**Can I point `/code-review ultra` at just a path, like one directory? I figured the ultra version accepts everything the regular one does.**

A path is a target for the regular command. In Claude Code, the local `/code-review` can target four things: your working diff, a pull request, a branch, or a path. `/code-review ultra`, which starts the research-preview cloud review called ultrareview, targets your working diff or a pull request.

For a single directory, then, use `/code-review`. To run ultrareview on your own work, enter this in a git repository:

```text
/code-review ultra
```

It reviews the diff between your current branch and the default branch, including uncommitted and staged changes.